**Q: Halfway through signing up for Claude Platform on AWS, a prompt asked me to accept something in AWS Marketplace. What triggered it, and who can explain what I'd be agreeing to?**

That prompt is for a private offer. When you sign up from the **Claude Platform on AWS** service page, the AWS Console looks for any private offer associated with your account, and it asks you to accept that offer in AWS Marketplace. For the terms of the offer, contact your Anthropic account representative.

Timing matters here. Discounts can't be applied retroactively, so anything you run on Claude Platform on AWS before the private offer is accepted won't be discounted afterward. Get your questions answered and accept the offer before sending traffic you want discounted.